An Anthropic account representative is the contact for every enablement matter around Access Transparency, the feature that records human access to an organization's covered content by Anthropic personnel. The representative receives requests for the feature, tells an organization whether it is already enabled, and discusses the use case of a platform that serves Claude to its own end users. Access Transparency is available to eligible customers, and eligibility can be checked in the contract terms or with the same representative.